**Five misconceptions about self-hosted Claude Managed Agents on the Claude API**

These corrections apply to servers whose inference provider, the service that answers model calls, is `anthropic` (the Claude API).

**"Any Claude Console login opens the product."** Access is requested through your Anthropic account team. If you belong to a Claude Console organization that already has access, sign in to the Claude Console and switch to that organization.

**"The model an agent names writes every reply."** When a safety classifier declines a request, another Claude model can answer it. This is server-side fallback. The server requests it by default, except for agents that pin a region, and it exists only with `anthropic`. Anthropic picks the fallback model, which might be less capable than the agent's own.

**"A fallback will show up among the events."** No event reports one. Retrieve the session: if a fallback model wrote the latest reply, the session shows that model's ID in place of the agent's.

**"Fallback can't be switched off."** Set `inference.model_fallback` to `false` and apply the change. The server then uses only the models that agents name, and a declined request ends the turn with a refusal, as happens with every other provider. Take the setting out before changing providers, because no provider other than `anthropic` accepts it.

**"Every Opus model runs faster with `speed` set to `"fast"`."** By default the server accepts fast mode for Claude Fable 5.2, Claude Opus 5.5, and Claude Opus 5. Claude Opus 4.6 accepts the setting but runs at standard speed. For Claude Opus 4.8 the server refuses it, as the Claude API does. The same list holds for a model gateway that uses the `anthropic-messages` format.